Tomasz inherited three Claude Platform features from a colleague at a property management firm, and he can't tell how to classify them in his architecture notes. One question sorts them: who decides what happens after Claude answers?

The listing summarizer sends one Messages API request and displays the reply. Nothing happens next, and Claude's answer is the result, so it is a single request.

The maintenance feature first asks Claude to label a tenant's message, and then the code sends a second request. The code decides, following an order written ahead of time, so it is a workflow.

The lease assistant is given tools, and Claude chooses each next step and which tools to use. Because Claude decides, it is an agent.

Tomasz labels the three by decider: nobody, the code, and Claude.